**Curious newbie here: can I read the instructions Claude Opus 5 gets when I chat with it on claude.ai?**

*I use the website and the Claude apps a lot, and I'd love to see what's sitting behind the conversation.*

Yes, you can. Those instructions are called the system prompt, and Anthropic publishes the one that Claude Opus 5 uses on claude.ai and in the Claude apps. The text appears in the system prompts release notes on Claude Platform, and this link takes you to the Claude Opus 5 entry: https://platform.claude.com/docs/en/release-notes/system-prompts/overview#claude-opus-5. That entry is specific to Claude Opus 5 and to those two surfaces, claude.ai and the Claude apps.